**What controls the moment a workflow run begins in Claude Managed Agents? I was hunting for a document-count threshold inside the `workflows` object.**

You're looking in the wrong place. The guidance on when to start a run goes in the agent's system prompt, as a line that tells the agent when to begin one. The `workflows: {type: "enabled"}` setting inside `multiagent` is what enables dynamic workflows, the background runs in which the agent runs many agents in phases.

`system` is a top-level field on `POST /v1/agents`. To add the line to an existing agent, update it with `POST /v1/agents/{id}` instead of creating a new one. If the agent is managed with `ant apply`, edit its file and re-run, because an outside update makes the next `ant apply` refuse to run.